**We need to assign someone to set up our own encryption key on Claude Platform on AWS. What must that person hold on the Claude side and on the AWS side?**

To get started with customer-managed encryption keys (CMEK), the person needs:

- **In the Claude Console:** the **Admin** role.
- **On the IAM principal used to sign in:** `aws-external-anthropic:AssumeConsole`.
- **In the AWS account that hosts your organization:** `kms:CreateKey` to create the AWS KMS key and `kms:PutKeyPolicy` to set its policy.

Note that the KMS permissions have to be in the hosting account specifically. Later steps, such as adding, viewing and attaching the key, each call for further IAM actions on that same sign-in principal.